Moving a web search setup from the Claude Messages API to Managed Agents changes what can be configured. `max_uses`, `citations` and `cache_control` are not available there. Domain lists and `user_location` still are, and they go on the `web_search` entry of the agent toolset. Adding that toolset is enough to get searching, since web search is on by default within it.